**Mounted memory store vs. memory store API call: which one is restricted?**

*Our Managed Agents agent works with a memory store mounted in its cloud sandbox. Separately, a helper script in that sandbox changes memory stores through the Claude API. Networking is `limited`. What has to change?*

Only the helper script needs attention. In Managed Agents (beta), the memory store restrictions for limited sandboxes apply solely to Claude API calls, so the mounted store keeps working. API calls from sandbox code that change memory stores are where the restrictions matter. Deleting a memory store, for instance, fails from the sandbox whether the key comes from the session's organization or from another one. Leave the mount as it is, and move the script's affected API calls out of the sandbox.